The `stable` release channel of Claude Code runs about a week behind the `latest` channel. For Enterprise Admin Console management in a Claude Desktop third-party (3P) organization, developers on `stable` should switch to `latest`, unless `stable` has already reached the version that the organization needs. That version is 2.1.336 or later, and later still for in-app Google, Workforce Identity, or Entra ID sign-in. Homebrew's `claude-code` cask uses `stable`, as do the apt, dnf, and apk install commands in Claude Code's docs.